**Dan Gilbert on Brainlabs' gains from Claude**

Dan Gilbert, Global CEO of the media agency Brainlabs, located the biggest gains from Claude in the depth and consistency of the work itself, a shift seen in SEO audits and in client reporting. "The strategists in the loop spend their hours on judgement, prioritization, and client strategy instead of mechanical assembly," he said. Anthropic's case study describes the result for clients as a different service, not a faster one, with real-time coverage and expanded capability that wasn't possible before.